**A file that won't accept typing, and an attachment that won't attach**

Lena, a technical writer, edits a documentation site stored in WSL 2 on her Windows machine, with Claude Code Desktop running inside that distribution. She opens a page in the app to fix a typo and finds she can only read it. Later she tries to attach a text file to her prompt and sees only an option for pictures.

Both are possible limits of a WSL session, the kind of Code tab session that runs in a WSL 2 distribution. The file pane, where files are displayed, may be view-only. When it is, Lena asks Claude to edit the file, for example: "Fix the typo in the second heading."

For attachments, the **+** menu shows what is allowed. If it offers **Add image** where **Add files or photos** would be, she can attach images only.